**Q: A reviewer flagged my MCP server as a possible "confused deputy." What does that mean here?**

In Model Context Protocol (MCP) authorization, version 2026-07-28, the confused deputy problem concerns MCP servers that act as intermediaries to third-party APIs. Attackers can exploit a server in that middle position: with stolen authorization codes, they can obtain access tokens even though the user never consented. If your server sits between MCP clients and another company's API, the warning is relevant to you. The specification also sets a countermeasure. An MCP proxy server that uses a static client ID MUST get user consent for each dynamically registered client before it forwards to the third-party authorization server, which may ask for additional consent.